**Branch protection rules and rulesets during an Approvals shutdown**

GitHub keeps required checks in two kinds of settings, branch protection rules and rulesets, and both need editing when you retire Claude's approval check. Go through every rule and every ruleset and take the entry named **Claude Approvals** out of its required checks. Finish this edit first, and only then turn off Claude Approvals for the repository, the GitHub organization or the whole Claude organization.